**I've used profilers that treat each column in isolation. Is /explore-data in Anthropic's data plugin the same?**

No, it also looks across columns. After profiling individual columns, the /explore-data skill in anthropics/knowledge-work-plugins has Claude search for five kinds of relationships and patterns. Foreign key candidates are ID columns that might link to other tables. Hierarchies are columns forming natural drill-down paths, such as country > state > city. Correlations are numeric columns that move together. Derived columns appear to be computed from others. Redundant columns hold identical or near-identical information.